To save on machines, a wedding planning startup runs its vendor-lookup tools, a metrics dashboard and a build service on a single host. Several staff members can create and save agents, and the platform engineer wants those agents limited to the lookup tools.

In self-hosted Claude Managed Agents, the vendor-lookup service is a Model Context Protocol (MCP) server, a service that gives agents tools, and its host goes in `mcp.allowed_hostnames`. An entry without a port is broad: anyone who can save an agent can point it at any port on that host. When the host runs other services, the entry should include the port:

```yaml
mcp:
  allowed_hostnames:
    - mcp.example.com:443
```

The engineer makes this edit in the settings file and applies the change before the agent is saved.